The `name` of a Claude Code plugin marketplace, set in its `marketplace.json` file, is unique among one user's registrations. Each user registers one marketplace per `name`. As a result, two marketplaces that share a name can't both be registered by the same user at the same time.